Leaving the managed-agents beta header off a request to a Claude Managed Agents thread stream makes the endpoint behave as if it were not there, even when the URL is spelled correctly. Thread endpoints sit behind the beta gate, so the header is required to reach them. An incorrect path or a bad session or thread ID produces the same outcome. In each of these cases, the status code returned for the stream URL is 404.